# Briefing: sign-in failures in the Claude Office add-in

**Scope.** The debug command of Anthropic's claude-for-msft-365-install plugin describes four sign-in and Entra token symptoms in the Claude Office add-in. One is expected behaviour, and three need action.

**Popup closes immediately or loops.** The tenant hasn't granted admin consent to the Claude app. Running `/claude-for-msft-365-install:consent` generates the consent URL, which a Global Admin approves. In an error paste (the text from the add-in's **Copy error details** button), the raw error shows `user_canceled`, because the broker maps any unclassifiable close of the popup to that value.

**Silent SSO fails, then an interactive popup works.** This is expected on first run, before a service principal exists in the tenant. The silent path succeeds once admin consent is granted.

**`AADSTS50194: …not configured as a multi-tenant application` / `Use a tenant-specific endpoint`.** Two conditions combine here. The `graph_client_id` app (or the `entra_scope` resource app) is single-tenant, and the add-in build is old enough to still request tokens against the `/common` authority. Newer builds resolve a tenant-specific authority automatically when `graph_client_id` is set. Users should update to the latest add-in version, since an old build has no manifest workaround.

**`entra_scope requires graph_client_id`.** The configuration sets `entra_scope` but omits `graph_client_id`. Both must be set, because custom-scope access tokens have to be issued by the customer's own Entra app, not the default one. The build script also rejects this pairing.

**Where each remedy lies.** Admin consent resolves the first two symptoms, an add-in update resolves the third, and setting both parameters resolves the fourth.